# When the stored history is behind, ahead, or silent

Comparing Activity Feed records with Security posture results in the Claude Compliance API often comes down to which side is further along.

**The store is behind.** The response shows an `attestation`, yet the store has no activity for the control, or all of them predate `attested_at`. This can happen because the feed leaves some changes unrecorded: the attestation may be older than the feed's first activity for that control, and in rare cases no activity exists. The verdict is Look into, handled by the placeholder rules; a placeholder stands in for what one side lacks.

**The store lacks a failure.** An entry with `status` `failed` and a `null` `current_value`, where the newest activity is missing or is not `control_failed`, means that the store lacks an attestation as Failed. The placeholder rules apply, and you act once when `status` leaves `failed`.

**The store has the failure.** If the newest `attested`, `changed`, or `renewed` activity is `control_failed` and `attestation` is `null`, there is nothing to compare. The verdict is Expected when `status` is `failed`, any status from the automatic check, or, from the end date (`review_date`, in UTC) on, `not_attested`. From that date on, act once when `status` leaves `failed`.

**The store is ahead.** An `attested`, `changed`, `renewed`, or `cleared` activity may be newer than the `attested_at` of a present attestation. With another activity at almost the same time, this is Expected, because such changes can be stored in either order. Without one, it is a Look into; contact Anthropic support once.

A combination that fits no other decision-table row is a Look into, flagged for review once.